**True or false: five claims about Claude Platform usage and cost reporting**

These claims concern the Usage and Cost Analytics API (beta; `/v1/organizations/analytics/usage` and `/v1/organizations/analytics/cost`) and the legacy Admin API reports (`/v1/organizations/usage_report/messages` and `/v1/organizations/cost_report`).

**"`limit` means the same thing in both families."** False. The analytics endpoints count rows, 20 by default and 1,000 at most. The legacy reports count time buckets: 7, 24 or 60 by default for `1d`, `1h` or `1m`, with maximums of 31, 168 or 1,440. Legacy callers follow `next_page` while `has_more` is true and keep repeated polling to about once a minute, though paging itself may be quicker.

**"A `/cost` page can hold more rows than `limit`."** True. Splitting by `cost_type` or `token_type` adds rows that `limit` ignores.

**"Five groupings plus `token_type` is too many."** False. Five `group_by[]` dimensions are allowed, and the two `/cost` splits are not part of that count. Dimensions that are not grouped come back `null`, and all filters apply to either endpoint. The `description` grouping of the legacy cost report has no place on `/cost`.

**"After an HTTP 410, resend the last page request."** False. With curl, paging means repeating the same parameters plus `page=<next_page>` while `has_more` is true. The 410 says the data refreshed and the cursor expired, so begin again at page one. The rule is the same when the 410 comes through an SDK iterator.

**"Priority Tier traffic is invisible in analytics."** False. Requests under a Priority Tier commitment are listed on `/usage` as `service_tier: "priority"`. They add zero token cost on `/cost`, and the commitment fee is not included in this data.